Rule 10 of the QuickDesign CLI skill tells Claude that the camera stays put unless the user explicitly asks for a change of angle or framing. The skill's reasoning is that documentary-style UGC (creator-style) video, such as a street interview, kitchen demo, founder POV, customer testimonial or vlog-style clip, reads as one continuous camera point. By default, every segment keeps the same framing, the same distance and the avatar in roughly the same position. Only the avatar's hand position, gaze or expression changes between segments.